**98% satisfaction in an enterprise pilot of Claude**

Ninety-eight percent of surveyed team members said that they were either satisfied or very satisfied with the AI tool their company was trying out. The result came from an initial pilot program in which Claude was incorporated into key workflows. The company was GitLab, the DevSecOps software platform, and the product was Claude for Work (the Claude Enterprise plan), as Anthropic's GitLab case study reports.